**Can Claude Desktop on 3P write me a sourced report?**

*I want Claude to look across the web and our connected tools, then write up what it found with sources. Is there a mode for that, and is it heavy on usage?*

Use **Research**. In Claude Desktop on third-party platforms (3P), version 20.24353.0 or later, with Unified Claude (the single **Claude** tab for chats and tasks), open the **+** menu of the message box and turn on **Research**. Claude then searches the web and your connectors and writes a report with sources. If web search is off or unavailable in your deployment, it searches only your connectors.

Usage can be substantial. One message with **Research** on can take dozens of requests to your organization's inference provider, and those requests count toward your token limit.